Kenji is reconstructing review conversations on his team's published Claude artifacts. He joins events on a comment ID, and every "resolved" or "reopened" event drops out of the result. He suspects missing data.

Nothing is missing. In the `claude_artifact_commented` activity from the Compliance API (`GET /v1/compliance/activities`), `claude_artifact_comment_id` is present only when the activity relates to a specific comment: a new comment, an author's edit of one, or an existing comment sent to Claude or withdrawn from Claude. It is absent for thread-level actions performed without a comment, such as resolve, reopen, deletion, an activation change, or a resolve by a Claude session.

Kenji should group events by `claude_artifact_comment_thread_id`, the comment thread's identifier, and use the comment ID only as extra detail. The thread field is optional too, so his query should tolerate a null value there.